A customer-support chatbot vendor is adding a sign-in callback on a newly acquired brand's domain. The product is already open to customers, and an earlier rename brought up no DNS prompt, so the engineer is surprised to see one now.

With a live Linked billing app in the Claude Platform OAuth beta, the Claude Console requests domain proof only when the homepage or a redirect URI has changed. It then examines all of the app's domains, including untouched ones, and names each that no proven domain of the organization covers.

After such a change, redirect URIs may sit on domains other than the homepage's, provided the organization proves each one. The engineer adds each DNS TXT record, clicks **Check**, moves on with **Next domain** or **Continue** once it reads **Proven**, and finishes with **Save and send**. Invoiced-billing organizations get no domain check.